**The Sales / Business Development Tear Sheet in the S&P Global Plugin**

A tear sheet is a short, formatted document about one company. The partner-built S&P Global plugin, in the GitHub repository anthropics/financial-services, has a tear-sheet skill that produces these documents for several audiences. One audience type is Sales / Business Development (BD), defined in `plugins/partner-built/spglobal/skills/tear-sheet/references/sales-bd.md`.

This version prepares a sales or BD team for a client meeting. Its emphasis falls on three things: understanding the prospect's business, seeing what the prospect's leadership is publicly prioritizing, and finding angles that connect the seller's product or service to the prospect's needs.

Among the skill's types, the Sales/BD tear sheet is described as the most narrative-driven. It reads like a briefing memo rather than a data sheet, and its financials are simplified to scale and trajectory. The default length is 1-2 pages. No strict convention governs that length, and readability takes priority over compression.

Its parts are listed in priority order. The first four are Company Header, Company Overview, Strategic Priorities & Management Commentary, and Financial Snapshot. When space is constrained, cuts start at the bottom of the list.

The reference file calls the Company Overview the most important part, even though it comes second, after the header. A rep who reads it should walk into the meeting with a solid grasp of the prospect. For that reason the file tells Claude not to paste the company summary from S&P Capital IQ (CIQ), which reads like an SEC filing and will lose a non-finance audience. The overview is rewritten as 3-5 sentences of plain prose explaining what the company does, who its customers are, how it makes money, where it operates and what makes it distinctive.